**Catching errors early in an Agent Skill**

An author who wants much better output from an Agent Skill on Claude Platform, with mistakes found early, can instruct Claude to check its work, repair whatever the check reports, and then check again. The cycle continues until the check comes back clean. This arrangement is called a feedback loop or validation loop, and its short form is "run validator → fix errors → repeat." It suits Skills that include code as well as Skills that contain none.